**How to Find Instructions for Managing Your Claude Data on Free, Pro or Max**

People on the Claude Free, Pro and Max plans can look up data-management tasks in the Consumers collection of the Anthropic Privacy Center. It is a set of 28 articles at https://privacy.claude.com/en/collections/10663362-consumers. The steps below match each task to its article.

1. **Open the collection.** Confirm that your plan is Free, Pro or Max, since those are the plans the Consumers collection is written for.

2. **Adjust your privacy settings for model improvement.** These settings can be changed, and the article "How do I change my model improvement privacy settings?" gives the procedure.

3. **Control who sees a chat.** Claude lets consumer users share a chat and also unshare it. Both actions are covered in "Share and unshare chats."

4. **Tidy up a single conversation.** To remove one conversation or give it a new title, read "How can I delete or rename a conversation?"

5. **Get your data out.** Exporting has its own article, "Export your Claude data."

6. **Ask about deleting what you sent.** The question of whether data sent through Claude can be deleted is taken up in "Can you delete data sent via Claude?"

7. **Delete the account.** Removing the account itself is a different task from deleting a conversation, and it is handled in "Deleting Claude accounts."

Steps 4, 6 and 7 all involve deletion, but each points to a distinct article, so pick the one that names what you want removed: a conversation, data sent via Claude, or the account.